Marisol builds back-office automation for a dental supply company. She writes the code that performs mouse actions on a desktop, and she needs to know what to do when a request for three rapid clicks arrives without any position attached.

The Claude API beta Messages reference covers this case in the computer toolset. Its `triple_click` tool, whose input type is `BetaComputerTripleClickInput`, triple-clicks the left mouse button at a specified (x, y) pixel coordinate. When `coordinate` is omitted, the triple-click happens at the current cursor position.

Her handler therefore has two branches. If the input carries `coordinate`, it clicks three times with the left button at that pixel. If the field is missing, it leaves the pointer where it is and triple-clicks there. The call arrives as a `tool_use` block with `name: "triple_click"` and `toolset_name: "computer"`.